Consistent use of the wrapper context is what the partner-built Zoom plugin recommends for React Native apps built on the Zoom Meeting SDK, where the wrapper is the object returned by the `useZoom` hook. The code starts by importing both the provider and the hook from a single package:

```tsx
import { ZoomSDKProvider, useZoom } from '@zoom/meetingsdk-react-native';
```

This advice and import come from the example called Provider Hook Pattern, part of the plugin's React Native Meeting SDK skill in the anthropics/knowledge-work-plugins repository on GitHub.